**Hardly any of our machines have sensors on them, so I figure Claude's breakdown diagnosis would be running in some cut-down mode for us. Is that the case?**

No. The breakdown-diagnosis skill in Anthropic's Claude for Manufacturing plugin says that most assets are not instrumented, and it calls a run without sensor data "the normal run, not a degraded one." It tells Claude to proceed on maintenance history, close-out notes, photos and the manual, and to state clearly that sensor evidence was unavailable. A separate rule covers a sensor export that exists but does not cover the failure window. The skill has Claude say so and not reason from adjacent data.